**Seeing `workflow_run_open` in our Claude Managed Agents logs and nobody here knows what it means. What sets it off?**

That value appears in `error.details.error_code` on a 400 response, and it means a workflow run in the session hasn't ended. A workflow is a program that the agent writes to run many agents, and a run is one execution of it. Three requests in the Managed Agents beta can draw this error:

- **Updating the session's `agent`:** refused while any run is open, even a paused one.
- **Archiving a thread of an open run:** refused unless the server has already archived that thread.
- **Archiving or deleting the session:** might be refused with this code, or might succeed.

A run counts as open until its `workflow_run.status_ended`. Wait for that, or ask the agent to stop its runs.